A veterinary clinic network has Claude turn visit notes into take-home care sheets, thousands at a time. Its developer treats a successful submission as proof that the sheets exist, and the print queue comes up empty.

Submitting to the Message Batches API, which processes many Messages requests asynchronously, only starts the work. The batch object reports its stage in `processing_status`. A newly created batch shows `in_progress`, and the value becomes `ended` once every request in the batch has finished processing. That `ended` value tells the application that results are ready to retrieve, so the print step should wait for it. In the Python SDK:

```python
import anthropic

client = anthropic.Anthropic()
batch = client.messages.batches.retrieve("msgbatch_01HkcTjaV5uDC8jWR4ZsDV8d")
ready = batch.processing_status == "ended"
```

A batch that has ended can still contain requests that did not succeed, so each result's type needs checking too.